The Clangd LSP plugin for Claude Code requires clangd, the official LLVM/Clang language server, to be installed on the user's system. Its marketplace listing gives one command per platform.

On macOS:

```
brew install llvm
```

On Ubuntu/Debian:

```
apt install clangd
```

On Windows:

```
winget install LLVM.LLVM
```

With both clangd and the plugin installed, the language server activates automatically when C or C++ files are opened.